**Q: A colleague says to disable `WebFetch` after we replace it with our MCP tool. Wouldn't that turn off the very thing we just set up?**

Your colleague is right. In Claude Desktop on third-party (3P), when `replacesBuiltinTools` routes Web Fetch through your MCP server, also add `"WebFetch"` to `disabledBuiltinTools`. Sessions that use your tool keep Web Fetch despite that entry.

The entry removes Web Fetch only where Claude would otherwise fetch pages directly:

* Claude Desktop versions that ignore `replacesBuiltinTools`
* Claude Code in the terminal, when it follows your Enterprise Admin Console settings
* Users whose permission policy leaves the server out

A permission policy that sets its own `disabledBuiltinTools` must list `"WebFetch"` too.